# How to call a US regional Claude model on Amazon Bedrock from the shell

These steps send a request to Claude Opus 5.6 on Bedrock's `bedrock-runtime` endpoint through the US regional (CRIS) endpoint, which routes traffic within a geography. The model ID is `us.anthropic.claude-opus-5-6`, and the AWS region is `us-west-2`.

**1. Put the model in the URL.** A raw request goes to the path `/model/{model-id}/invoke`, so the model is named there.

**2. Sign the request.** cURL's `--aws-sigv4` option takes `"aws:amz:us-west-2:bedrock"`, and `-u` takes the access key ID and secret key joined by a colon. Add the session token in an `x-amz-security-token` header, along with the JSON content type.

**3. Write the body.** It contains `anthropic_version` set to `bedrock-2023-05-31`, plus `max_tokens` and `messages`.

```bash
curl https://bedrock-runtime.us-west-2.amazonaws.com/model/us.anthropic.claude-opus-5-6/invoke \
  --aws-sigv4 "aws:amz:us-west-2:bedrock" \
  -u "$AWS_ACCESS_KEY_ID:$AWS_SECRET_ACCESS_KEY" \
  -H "x-amz-security-token: $AWS_SESSION_TOKEN" \
  -H "content-type: application/json" \
  -d '{
    "anthropic_version": "bedrock-2023-05-31",
    "max_tokens": 1024,
    "messages": [{"role": "user", "content": "Hello, world"}]
  }'
```

**4. Alternatively, use the `ant` CLI.** The command-line tool takes the region from the `ANTHROPIC_BEDROCK_REGION` environment variable and the prefixed model ID from `--model`:

```bash
ANTHROPIC_BEDROCK_REGION=us-west-2 ant messages create \
  --model us.anthropic.claude-opus-5-6 \
  --max-tokens 1024 \
  --message '{role: user, content: "Hello, world"}'
```

With cURL the region appears twice, in the hostname and in the signing string. With `ant` it appears once, in the variable.